**Why `buildServer()` returns a new `McpServer` every time**

`buildServer()` is the factory that the TypeScript Model Context Protocol (MCP) weather example passes to the SDK's `serveStdio`. It constructs a fresh `McpServer` on each call, because `serveStdio` invokes it whenever an instance is needed. One of those calls is for a `server/discover` probe, and that instance is discarded if the client falls back to the 2025-era `initialize` handshake.

```typescript
function buildServer(): McpServer {
  const server = new McpServer({
    name: "weather",
    version: "1.0.0",
  });
  // server.registerTool(...) calls go here
  return server;
}
```